Self-hosted Managed Agents under Legacy ZDR is the one case in which zero data retention (ZDR) eligibility reaches Claude Managed Agents (beta). Outside it, running an agent is not ZDR-eligible. The resource that runs the agent is stateful, and the transcript it holds remains stored up to the point when the developer deletes it. That resource is the session.